After a teacher mentions that Claude offered to fill in an emailed sign-in number during a browser task, Grace is puzzled. She administers the Claude Team plan for a language school and never switched anything on. She wants to know where the behavior came from and whether she controls it.

Nobody had to enable it. According to Anthropic's Claude changelog of December 18, 2026, having Claude find two-step verification codes is generally available on Team plans and is on by default. With it on, Claude can find a code in a connected app, like email, and fill it in once the user gives their OK. As an admin, Grace can turn the feature off in Organization settings. If she leaves the default alone, it stays on.